Claude Managed Agents divides into two hostable parts, the sandboxes and the service. Sandboxes are isolated workspaces, such as containers or VMs, in which an agent's tools execute commands and work on files. The service consists of the API, the agent loop, and the storage that holds agents, sessions and session history. Self-hosted sandboxes move the first part to you, and self-hosted Managed Agents moves both.